# Worked Example: Spotting MCP Primitives in Claude's Chat Interface

The Model Context Protocol (MCP) defines three core server primitives, and each has a different controller: users control prompts, the application controls resources, and Claude controls tools. A short walk through Claude's official chat interface shows an illustration of each. At every step, ask who makes the decision.

**Step 1: Look below the chat input.**
You see conversation starter buttons, such as "Career chat". Nothing happens until a person clicks one, and the click begins a predefined interaction. The user is the one deciding, so these buttons are examples of prompts, which are user-controlled workflows.

**Step 2: Click "Add from Google Drive".**
The application fetches a list of your documents and displays them in the UI. Although your click set things in motion, fetching and presenting the list is the application's own behavior, and it serves the interface. This option demonstrates resources, the app-controlled primitive.

**Step 3: Ask Claude to perform a calculation or execute some code.**
Claude automatically decides to use an available tool, such as JavaScript execution, so that the result is accurate. The decision to call the function comes from the model, which makes this a case of tools at work.

**Result of the walk-through**

| What you did | Who controlled the behavior | Primitive illustrated |
|---|---|---|
| Clicked a starter button | You, the user | Prompt |
| Opened "Add from Google Drive" | The application | Resource |
| Requested a calculation | Claude | Tool |